A sales operations analyst has inherited a 2024 forecasting pipeline that sends large batches of regional sales notes to Claude. The code selects one particular model with no comment, and her manager asks why the previous team picked it over its siblings.

The model is Claude 3 Sonnet, and the choice matched the guidance of that period. A reference answer in the evaluation set of the Claude Cookbook's Retrieval Augmented Generation guide (published July 2, 2024) identified Claude 3 Sonnet as offering the best balance of intelligence and speed for high-throughput tasks. Sales forecasting and targeted marketing were the examples given.

She can report that a high-volume forecasting job needed both capable answers and fast turnaround, and that Claude 3 Sonnet was the model described as balancing the two. The comparison applied to the Claude 3 models as of July 2024 and does not rank current models.